A contractor has just joined a client's project and cannot yet remember where anything lives. She knows that in Claude Code, typing `@` followed by a file path pulls that file directly into context, so she keeps flipping to a file browser to copy exact paths. Claude Code's autocomplete removes that detour. She types `@` in the prompt and then presses **Tab**, and autocomplete shows every file in reach.

From there she can find the file she means and finish her request, ending up with a prompt like "the styles in @src/components/Button.tsx look off, check against @docs/design-system.md". She pastes no file contents along the way. These `@` references also work for whole directories when her question covers more than one file.